A journal referee receives a proof produced by a multi-agent run and wants to know whether the final check of the draft was done by the ordinary helper or the higher-effort one.

For the math-proof plugin's `/math-proof:siege` skill, the answer depends on how far the rounds went. After the rounds end comes the proof tail, in which a judge drafts proof.md and workers check it. The tail's workers are those of the extra-query waves, the commit wave, and r3_verify, the query that checks the draft step by step. They use `math-proof-worker-deep` if a wave ran in round ESC_ROUND, the escalation round, or later. Otherwise they use `math-proof-worker`.

The run's state.md expresses the condition as R ≥ ESC_ROUND. A run whose waves all came before ESC_ROUND had its draft verified by `math-proof-worker`.